**I've got a `platform_plugin_directory_submission_updated` event and I can see a status, but there's no plugin name on it. How do I figure out which plugin it's about?**

Match it to the creation event. In the Claude API compliance feed at `GET /v1/compliance/activities`, a plugin directory submission is a request to list a plugin in the public plugin directory. The name of the plugin being submitted lives in `plugin_name` on `platform_plugin_directory_submission_created`. The update activity instead adds `status`, a string giving the submission's status after the update. Both carry the same kind of `submission_id` (for example "psub_01HX..."), so join the update to the created record on that ID to get the name.